The owner of a small architecture studio's Claude Team plan has been copying each support reply into a message to his IT admin, then pasting the admin's answers back. He wants the admin to talk to Anthropic directly, but the admin can't see the chat.

A Claude support conversation started in the messenger includes only the person who started it. The way to add someone is through email. Each reply from Anthropic is also emailed to the address on the owner's Claude account, so he opens that email thread, replies, and cc's the colleague. It might be the IT admin or the user affected by the problem. Once cc'd, the colleague's replies join the same conversation, and the copying and pasting can stop.